**Getting a 400 on `repository_url` when validating a plugin marketplace. What format does it want?**

Validate Plugin Marketplace Repository (`POST /v1/organizations/plugin_marketplaces/validate_repository`, Plugins API, Claude Enterprise only) requires `repository_url` to be the `https://` URL of the public github.com repository that holds the marketplace, such as `https://github.com/example-org/example-marketplace`. You get a 400 when the URL:

- is longer than 2,048 characters
- uses another host or another scheme
- has a port other than 443 or 80
- contains credentials
- doesn't name exactly `owner/repo`

A trailing `.git` or `/` is accepted. To pick a branch or commit, use the separate `ref` parameter instead of extending the path. A private or missing repository isn't the cause of a 400, since that comes back as a report with `valid: false`.